**403 or 429 in edge logs during a Claude connector attempt**

Status `403` or `429` entries in your edge logs are what to search for when you suspect that Claude's requests to your MCP (Model Context Protocol) server are being turned away at the edge. Where they turn out to be the cause, the remedy is to add Anthropic's published egress IP range to your allowlist. This log review is the "No WAF block" step of the Claude connector diagnostic checklist, where WAF stands for web application firewall.